Typos in a query string stop the whole request on the Claude Platform Compliance API, which never skips a parameter that the endpoint does not define. The caller receives HTTP 400 with type `invalid_request_error` and a message that states the rejected name. When that name is close to a defined one, for instance with the `[]` suffix left off or with brackets where a dot belongs, the message also suggests the right name. The text of this error starts with `Unknown query parameter:`.